Each morning, a portfolio manager needs a summary of what happened overnight, and later in the day she wants to see how the book would look under a few alternative moves. She also sits on a committee choosing between two possible deals. Which of these jobs suit an AI system? Anthropic's guide "The AI investment firm" answers under the front-office portfolio management and deals seat. Claude takes on the morning brief, what-ifs and diligence checks. Judgment, market view and which deals to do stay with the team. The guide's model gives Claude the routine work and leaves decision-making to people, so her committee still picks the deal while Claude prepares the brief, runs the what-ifs and does the checks.